**Q: Why does the privacy-legal PIA skill care where I'm going to send the document?**

The reason is privilege. Before producing output, the `pia-generation` skill in Anthropic's privacy-legal plugin (anthropics/claude-for-legal) runs a destination check. If you have named a destination for the Privacy Impact Assessment (PIA), such as a channel, a distribution list, a counterparty or "everyone", the skill tells Claude to ask whether it is inside the privilege circle, meaning the group that can receive the document without losing its protection. According to the skill, sharing with public channels, company-wide lists, counterparty or opposing counsel, vendors, and clients (for work product) waives the protection. The skill points to `## Shared guardrails → Destination check` in the plugin's CLAUDE.md as the canonical rule.